# Morning triage: a nightly agent left an incomplete report

A nightly scheduled deployment on a self-hosted Claude Managed Agents server gathers data through a custom tool, an MCP server, and some documents, and it keeps notes in a memory store. When the report is thin or missing, ask these questions in order.

1. **Did the run happen, and on time?** Scheduled deployments on a self-hosted server have extra limits on what they can use, and runs can be late or skipped.
2. **Did the session end early?** Look at the last documents and search results that it received. One that is too large can end the session. Trim such inputs to fit the model's context window.
3. **Were the MCP tools present?** Some failed MCP connections get no retry. If tools are missing, a new session might be needed to restore them.
4. **Did an MCP call return too much?** A result above the 8 MiB limit is refused, and the model reads an error where the data should have been. Ask the MCP tool for a smaller result.
5. **Was the custom tool's output long?** Expect no warning here, because long text in a custom tool result is cut silently. Compare what the tool produced with what the report covers, then reduce the output to what the agent needs.
6. **Are the notes out of date?** On a self-hosted server, syncing memory stores is the job of your workers. Confirm that they were prepared as for memory stores in self-hosted sandboxes.